**Lecture notes: five precautions and the threat behind each**

An agent built on the computer toolset (beta, in Anthropic's Python and TypeScript SDKs) acts on what it sees. Because the display shapes Claude's next move, a webpage or notification can try to redirect typing into the wrong window or provoke an action with real consequences. Five steps are due before the driver, your class that operates the desktop, touches anything but a throwaway machine.

*Containment* limits the damage. The desktop lives in a dedicated container or VM, one per session, with minimal privileges, no credentials, no host mounts, and only the applications the task needs. The API-calling code runs elsewhere.

*Gating* puts the `confirm` callable in front of actions that have real effects.

*Removing command surfaces* stops keystrokes from becoming commands. A focused terminal, run dialog, or launcher runs whatever arrives through `type`, `key`, or `hold_key`, and clicks can start programs. Where the task can't do without one, a person approves keyboard input and clicks first, and isolation confines a command to what the task needs.

*Refusing input* covers values the desktop shouldn't honor: a point beyond the screenshot, a `wait` of several minutes, an enormous `repeat` or `scroll_amount`. The driver answers with `ToolError`, raised in Python and thrown in TypeScript, and doesn't adjust the value to fit.

*Distrusting the screen* extends to window titles and clipboard text. None of it gets run or passed along unchecked.

Of the five, the SDK carries out gating alone, and only through the callable you hand it. The other four fall to your driver and deployment. The security considerations for the computer use tool apply on top of them.